Jonas maintains build tooling for a mobile app company. His managed settings pre-approve certain actions in Claude Code and choose the permission mode that sessions start in. He has copied `permissions.deny` and `permissions.ask` into the JSON in the Enterprise Admin Console and wants to do the same with the approvals.

The console can't take them. Four things fall outside what it sets: allow rules (`permissions.allow`), the default permission mode, `agent`, and `skillOverrides`. They need managed settings on the computer.

Jonas should therefore keep managed settings beside the console and hold these values there. The computer's values stay in force after a developer signs in to the organization, provided the computer runs Claude Code 2.1.337 or later, so he should confirm versions across the team first.